Spotting creative fatigue early and refreshing ad copy and creative are two capabilities that appear together in one paid media plugin's description, next to the building of lookalike and custom audiences. All three belong, by its own Claude marketplace listing, to the Adspirer Ads & Performance Marketing Agent, under the heading of ad management and campaign optimization.